Someone who wants Claude to find a document in their Drive, read it, and save a new file there uses the Google Drive connector. Its changes can also include sharing, moving, and trashing files. One limit comes from Google: for a file that Claude did not create, renaming, sharing, moving, or trashing it may not be possible through the connector. If Claude can't move a spreadsheet that a colleague made, for example, the place to move it is Google Drive.